Two routes lead to an agent and an environment in Claude Managed Agents (beta): write SDK code, in C# for instance, that creates them, or describe them in files that live in version control. The file route is the recommended one. Creation in code is the fallback for cases that require it, and there it should happen in setup with the IDs saved, because agents persist and are referenced by ID. The command that syncs the version-controlled definition files is `ant apply`.